# Knowledge Skills and Action Skills in the `code-quality` Template

The create-cowork-plugin skill in Anthropic's knowledge-work-plugins repository includes a mid-level template, a sample plugin named `code-quality`. It brings together domain knowledge, user-initiated actions and external service integration through three skills and a `.mcp.json` file at the plugin root. The three skills show how reference knowledge and actions can be kept in separate files within one plugin.

The `coding-standards` skill holds the domain knowledge. Its description opens with "This skill should be used when the user asks about" and continues with topics such as "style guide" and "naming conventions", and its frontmatter, the YAML block at the top of `SKILL.md`, includes a `metadata` field with a `version`. The body lists core rules, such as camelCase for variables and functions and a maximum line length of 100 characters, followed by an import order. The complete style rules by language are kept in `references/style-rules.md`, which the skill names under "Additional Resources".

The `review-changes` skill is an action that draws on that knowledge. Claude runs `git diff --name-only` to list the changed files, then reads each one, checks it against `coding-standards`, looks for potential bugs or anti-patterns and flags security concerns. The result is a summary giving the file path, the severity (Error, Warning or Info), a description and a suggested fix.

The `fix-lint` skill is the second action, and it makes corrections. Claude runs `npm run lint -- --format json 2>&1` and parses the output. Auto-fixable issues are fixed directly, manual-fix issues are corrected according to project conventions, and issues that require architectural changes are skipped. A second linter run confirms that the output is clean.